**Worked example: furnishing three rooms with the commerce-agents shopping agent**

This invented case applies the `planning-goals` skill from anthropics/commerce-agents. A customer writes: "Furnish my bedroom, kitchen nook and home office for $1,500. I work from home, so the office matters most."

*Framing.* The skill tells Claude to cut a goal into three to eight steps along the lines the customer works in, labeled in their words. Here that means "bedroom", "kitchen nook" and "home office". A stated budget is split visibly in round numbers, with larger shares on the steps that carry the goal: $700 for the office, $500 for the bedroom, $300 for the nook.

*Filling.* Because the request names the goal, framing and filling belong in the same turn, with searches run and items attached. How many chairs the nook needs is a choice inside a step, so it appears there as a written assumption and does not delay the items.

Each step carries one pick. Suppose the office search returns a cheaper desk and a sturdier one. Price against durability costs the customer something either way, so a second option is allowed. Suppose also that the nook's only match costs $340. A sole match above the step's share stays on the step, marked over budget. Had nothing come back, the step would count as a gap only after a search broad enough to have found the item, and no step counts as covered until a search in this conversation returns its item.

*Changing.* The customer asks for a different bed. Only the bedroom step changes, earlier edits stay, and the plan is presented again. When the customer says "add the home office", Claude is to put in that step's set and say in one line what went in.